The delete keeps bouncing for an admin at a courier company who wants Anthropic to forget the Amazon S3 bucket behind a parcel-claims summarizer. The bucket is customer-owned storage for Enterprise Frontier Safeguards (EFS), a beta on Claude Platform, and the Admin API delete targets its External Storage, meaning Anthropic's record of the bucket. Two conditions are worth checking.

The first is status. Anthropic refuses the delete while the bucket is `active`, which means that a workspace is set to use it. Detach the bucket from each workspace by setting every storage field that names it (`inference_data_privacy.safeguards_storage`, `inference_data_privacy.transcripts_storage`) to type `internal`; after the last detach the status becomes `draining`.

The second is the organization's policy. As long as the policy lists this bucket, Anthropic refuses the delete, and it keeps refusing until the bucket is removed from the policy.